**Why summing expenses consumed so many tokens**

Receipt URLs, approval chains and merchant details are not needed to add up travel costs, yet `claude-sonnet-4-6` read all of them in a Claude Cookbook example published November 24, 2025. Potentially more than 100 expense records per employee entered its context window so that it could parse them, total them and check the totals against budgets. The cause was traditional tool calling, where whatever a tool returns is passed to the model in full. The example appeared in the tutorial on Programmatic Tool Calling (PTC), a Claude API feature that lets code filter such results before they reach the model.